**Q: New to Claude plugins here. When I hook up Merch Maker, I do have to log in to something first, right?**

Yes. Merch Maker, the Claude marketplace plugin for designing custom merch in the chat, has you sign in when you connect it, and the sign-in uses an email code. Its listing puts this first under "What to know". Signing in is separate from buying anything. According to the listing, Merch Maker never places an order or takes payment on its own, and you confirm and pay yourself on the checkout page at merchmaker.ai.